Doubling the base rate twice walks up the three higher-priced models of the current Claude lineup. Per million input / output tokens, $2 / $10 buys Claude Sonnet 5.6, $4 / $20 buys Claude Opus 5.6, and $8 / $40 buys Claude Fable 5.2. The cheapest entry, priced from $0.10 / $0.50, is Claude Haiku 5.5. A higher price brings no larger listed limits, because all of them offer the 1M context and 128K max output that Claude Sonnet 5 has.